**Resuming a desktop coding task from a phone or the web**

Picking up a task on a phone with the Claude mobile app, or on the web, is possible even when that task began as a local session in Claude Code on desktop. The session is first sent from the desktop app to the cloud. Since Anthropic's update of February 20, 2026, the desktop app has offered a button for that step, labeled "Continue with Claude Code on the web".